**When a file from Claude opens in Word or a preview on your phone**

If a .docx report that Claude generated appears in the Word app, or another file shows up in your device's system preview, the mobile app is working as intended. Files created in Claude for iOS and Claude for Android open in either the system preview or a separate app. The action that triggers this is tapping "Download" on a file produced by Claude's file creation capability.